**Turning on Claude cache diagnostics in a Java chat loop**

*Is this a beta thing, and what does the setup look like across a whole conversation?*

It's non-beta, so `client.messages()` is the path. In the Anthropic Java SDK you pass a `DiagnosticsParam` to `.diagnostics(...)`, and its content differs between the first turn and later ones:

```java
// first turn
.diagnostics(DiagnosticsParam.builder().previousMessageId((String) null).build())

// later turns
.diagnostics(DiagnosticsParam.builder().previousMessageId(previous.id()).build())
```

Here `previous` is the message returned on the turn before. Keep the `(String)` cast on the first turn, because a bare `null` makes the call ambiguous. Also mark the block that you are caching with `CacheControlEphemeral`, which is in `com.anthropic.models.messages`.